Two sibling projects at a sailing school, a PHP booking site and a Ruby lesson planner, refer to the same enum on Claude's beta messages. Once both SDKs move to API version `2026-10-21`, the name is missing from its old location, and the developer considers replacing it with hand-typed values.

The `ClearAt` enum still exists. It moved together with its field, which now belongs only to the beta system message class, `BetaSystemMessageParam`.

| SDK | Old name | New name |
| --- | --- | --- |
| PHP | `BetaMessageParam\ClearAt` | `BetaSystemMessageParam\ClearAt` |
| Ruby v2 | `BetaMessageParam::ClearAt` | `BetaSystemMessageParam::ClearAt` |

In Ruby the class sits under `Anthropic::Beta`, which makes the full constant `Anthropic::Beta::BetaSystemMessageParam::ClearAt`. In PHP the beta classes are in `Anthropic\Beta\Messages`. User and assistant messages no longer carry the field in either SDK.